It is late in the day, and a technical co-founder at a meal-planning startup needs to take one departing engineer out of the company's organization. He has a terminal open and prefers a single command to writing a program.

The Claude API's Remove User endpoint removes a member from the organization, and curl can call it directly:

```bash
curl https://api.anthropic.com/v1/organizations/users/$USER_ID \
    -X DELETE \
    -H 'anthropic-version: 2026-10-21' \
    -H "Authorization: Bearer $ANTHROPIC_API_KEY"
```

Before running it, he sets the shell variable `USER_ID` to the engineer's User ID and `ANTHROPIC_API_KEY` to his key. The `-X DELETE` flag selects the HTTP method, the key travels as a bearer token in the `Authorization` header, and the `anthropic-version` header is optional on this endpoint. A successful response has `type` set to `"user_deleted"`.